**Q: Beginner question: my agent has to read a CSV and edit code from our GitHub repo. With the sandbox on our own machine, how does that stuff get in there?**

You put it there. In a self-hosted sandbox for Claude Managed Agents (beta), you stage input files such as the CSV yourself, and mounting the GitHub repository is your responsibility too. The session resources that handle this elsewhere, `file` and `github_repository`, are features of the cloud environment, where Anthropic manages file and repository mounting. They're among the things you give up by self-hosting. If you don't need tools to run on infrastructure you control, a cloud environment lets you keep using both resource types.